**Gap inventory files: two timings**

Gap inventory files capture the implicit knowledge in a codebase that a new language requires to be handled, marking places where code must be refactored rather than just translated. Both engineers in Anthropic's July 16, 2026 article on code migrations with Claude Code created them, at different times. Jarred Sumner inventoried the gaps up front for Bun's Zig-to-Rust port, which is the order the six-step process follows. Mike Krieger translated his Python code to TypeScript first and then created the inventory by auditing afterwards. The article notes that a team may need to do both.